Someone who wants Claude to work with live location data, for example to build a map, a dashboard or an app, can link Claude to Mapbox's location infrastructure. The link is made by the Mapbox connector, found in the Claude marketplace at claude.com/marketplace/plugins/mapbox-mcp, where it appears under the tagline "Location infrastructure for AI. Build maps, dashboards, and apps with live location data."